"The logs can't tell us how it split the shipment lines," a colleague at a freight-forwarding startup said after their agent assigned product categories to a large manifest. He was about to add code that makes every helper write its assignment to a file.

That code is unnecessary. In Claude Managed Agents (beta), a dynamic workflow is the plan an agent writes for work with many pieces, and the events and threads of its run do show how the work was divided. The `workflow_run.created` event holds the names and descriptions of the run and of its phases. Each thread, the isolated event stream of one agent, shows its starting input in `agent.thread_message_received` on its own stream. For agents that the workflow defined, the thread's `agent` also carries `system`.

All of this is readable without a paid turn. The workflow's own text is the part that no stream or endpoint returns.